A deployment bot for an accounting firm's month-end-close plugin retries every conflict response. Usually the second attempt works, but one promotion keeps failing however often it repeats.

Conflicts on `POST /v1/organizations/plugins/{plugin_id}`, the served-version change in the Claude Enterprise Plugins API, have different causes, and the bot should read `error_code`. A `409` with no `error_code` means an upload to this plugin or another served-version change is still in progress, so retrying shortly is correct.

A `409` with `skill_name_taken` is a naming clash. The plugin is in the library marketplace (the default destination for uploaded plugins), and the chosen version contains a skill whose name an organization skill now uses. There are three remedies: choose another version, upload a version with the skill renamed, or remove the organization skill in claude.ai.